**Who may take over a request that uses async tools?**

Only a model with async tool support can be chosen to take over a Claude Messages API request that carries the wait tool, a running result, or a late result. Running and late results are the in-progress and later-arriving answers to an async call. An application can choose the replacement in two places. It can switch models in its own code, which is client-side fallback, or it can list models for server-side fallback. In the second case, one unsupported model yields a 400 error. The parameter that holds that list is `fallbacks`.